**Finding out who is billed for Claude Code fast mode**

Before looking for fast mode charges, a Claude Code user needs to know whether requests go to a Claude subscription or to a Claude Console organization, because each reports spend in a different place. Console billing is signaled by a row labeled `API key`. A subscription sign-in is signaled by a row labeled `Login method`, for instance `Claude Max account`. The command that displays these rows is `/status`, so it is the first thing to run.